An on-call engineer at a parcel-shipping startup groups Claude API alerts by the diagnosis header's pattern word. One bucket, labelled `not_applicable`, keeps growing, and she assumes it is noise.

It is a real failure of preserved thinking, the feature in which earlier `thinking` blocks are replayed and verified. When a thinking block has gone missing from the middle of the sequence while the rest of the prefix is intact, the chain check fails, and the useful information sits in the kind:

```
kind=predecessor_missing; pattern=not_applicable
```

Running the diff script `prefix_diff.py` on the two requests shows the same problem this way:

```
! messages[i] re-sent with a different set of thinking blocks
```

Her alerts should key on the kind as well as the pattern. The repair is in the application: replay a contiguous window of the original thinking blocks, dropping only from the front or the back.